The Claude for Government session is what Claude Desktop receives at the end of an organization sign-in. After the user signs in through the browser, confirms that the pairing code there matches the one in the app, and approves, Claude for Government issues the app a session for that particular user. Claude Desktop stores the session on the device in encrypted form.